Order matters when kicking off work in a Claude Managed Agents session from a shell: open the live event stream, then deliver the prompt. Events produced before `ant beta:sessions:events stream` is open never arrive on it. The prompt itself travels as a `user.message` event whose content is a text block, addressed to the session ID stored in `$SID`:

```sh
ant beta:sessions:events send --session-id "$SID" \
  --event '{type: user.message, content: [{type: text, text: "Summarize X"}]}'
```

The subcommand for this delivery, in Anthropic's `ant` CLI, is `beta:sessions:events send`.